# One Incident in the On-Call Kit, in Order

This timeline follows the incident loop that Anthropic's On-Call Kit defines for Claude in a Slack channel.

**Alerts fire.** The team's existing alerting detects the problem, and any page-worthy alert pages a human directly. Claude is never the detector. Its job is to watch the alert channels, triage what fires and correlate across channels, because five alerts are often one incident.

**Triage.** The `triage` skill, a markdown instruction file for this one job, has Claude classify the symptom, load the matching reference file, check `lessons.md` for known causes and post a grounded diagnosis with evidence links.

**Pushback.** The human on-call may ask whether the cause is something else. Claude tests that hypothesis against the data and reports back whether it holds or not.

**Proposal.** Where the team uses feature flags, Claude's proposed fix can include a ready-to-execute canary ramp plan. The plan states the flag, the percentage steps, the hold time at each step and the single metric that aborts the ramp. The kit never touches a flag itself.

**Decision.** The human cross-examines the proposal, chooses, and either deploys or approves a gated action.

**Verification.** In the stage the kit calls "Watch it land", Claude polls the affected metrics until they return to baseline and then posts confirmation.

**Close and learn.** After a human closes the incident, Claude appends what was learned to `lessons.md`. Every resolved incident gets an entry, and patterns that recur are promoted into reference files by pull request.

**Monday morning.** The `handoff` skill produces a triage-ready summary in three parts: what happened, what it means and what you should do.